**The earnings preview report as a single HTML file**

Anthropic's GitHub repository anthropics/financial-services contains a partner-built S&P Global plugin, and one of its skills is earnings-preview-beta. The skill's file report-template.md supplies the HTML foundation for an earnings preview of one company. Its data, charts and narrative are customized from the research gathered in Phases 1-5 of the skill.

The report is delivered as one self-contained HTML file. All CSS is embedded in the page, so no external stylesheet is needed. An `@media print` block supplies print-friendly styles, and the layout is responsive so that it works both on screens and on paper. The intended length is 4-5 printed pages.

Interactive charts come from Chart.js, which is loaded from a content delivery network (CDN). The template pulls two scripts from jsDelivr: Chart.js 4.4.7, as `chart.umd.min.js`, and chartjs-plugin-annotation 3.1.0. Both tags carry a sha384 `integrity` hash and `crossorigin="anonymous"`. The first looks like this:

```html
<script src="https://cdn.jsdelivr.net/npm/chart.js@4.4.7/dist/chart.umd.min.js" integrity="sha384-vsrfeLOOY6KuIYKDlmVH5UiBmgIdB1oEf7p01YgWHuqmOHfZr374+odEv96n9tNC" crossorigin="anonymous"></script>
```

Content follows a fixed order. Page 1 is the cover and thesis. Page 2 carries consensus estimates, themes and news. Pages 3-5 hold the charts and tables, numbered in sequence under the heading "Financial & Competitive Analysis". The document closes with "Appendix: Data Sources & Calculations".